A paralegal wrote instructions for reviewing contracts, but they switch on whenever anyone in the office mentions a document of any kind, including meeting notes.

When a skill loads for unrelated queries, Anthropic's "The Complete Guide to Building Skills for Claude" lists two fixes besides negative triggers (statements of when not to use the skill). Both are edits to the `description` field in SKILL.md. The first is to be more specific:

```yaml
# Too broad
description: Processes documents

# More specific
description: Processes PDF legal documents for contract review
```

The second is to clarify scope, as in the guide's payment example:

```yaml
description: PayFlow payment processing for e-commerce. Use specifically for online payment workflows, not for general financial queries.
```

The paralegal's description matched the too-broad version, so he rewrites it to name the file type, the kind of document and the task, and he states where the skill's scope ends.